"Appendix: Sources" is a numbered table in the guideline template of Brand Voice, the Tribe AI plugin for Claude Cowork. For each source, a row records its title, platform, type, date, the key sections used and a High, Medium or Low confidence. AUTHORITATIVE and OPERATIONAL are the types that the template shows as examples.

```
| # | Source | Platform | Type | Date | Key Sections Used | Confidence |
|---|---|---|---|---|---|---|
| 1 | [title] | [platform] | [AUTHORITATIVE/OPERATIONAL/etc.] | [date] | [sections] | [H/M/L] |
```